Kenji automates setup for an agency that keeps one Claude API workspace per client. His script merges two spreadsheets into a list of workspaces whose traces should reach the agency's collector. The merged list has duplicates, and one row may be wrong.

The list belongs in `workspace_ids`, inside the `workspaces` parameter of `POST /v1/organizations/telemetry_destinations`, the call that registers an OpenTelemetry telemetry destination. It takes workspace IDs of the form `wrkspc_...`, at most 100 per request.

```json
{
  "endpoint_url": "https://gateway.example.com",
  "workspaces": {"type": "include", "workspace_ids": ["wrkspc_..."]}
}
```

Duplicates are harmless, since an ID sent more than once is added once. The doubtful row matters more: if the Claude API refuses one of the IDs, it doesn't create the destination at all. Should his script omit `workspace_ids` on create, the destination's list starts empty.